**Q: If a delivered message's content is missing from a Compliance API remote session transcript, do I lose the attribution too?**

It depends on why the content is missing. In the "Retrieve remote session messages" endpoint, `delivery` is the server-recorded attribution for a message that the session received outside its own turns. A delivered message whose content is withheld for size keeps its `delivery`. When the content could not be read, the outcome varies by type. A `poll_event` has `delivery` null. Other types carry only `type`, with every other field null, or, if the message was stored before 2026-08-17 UTC, may have `delivery` null. A null `delivery` on an unreadable entry therefore does not rule out a delivered message.